**Bodies look identical, yet the Claude API reports a mismatch**

When the API says that a retry differs from the refused request and you can find no difference in the bodies, look at two places. First compare the `anthropic-beta` headers, since a beta sent on just one request can trigger a message indistinguishable from a body mismatch; both requests should carry the same set. Next check whether your code stripped thinking blocks. This applies to redeeming a token with fallback credit, the beta (`fallback-credit-2026-07-01`) that credits cached input on a retry after a refusal.